**Worked example: adding an agency's own system as a Claude for Government connector**

Dana administers Claude for Government for an agency that runs its own equipment-inventory server. She wants Claude to reach that server from Claude Desktop and from no other product. A connector, which lets Claude reach another service, is the feature for this.

She goes to the Connectors card and selects **Add connector**. She names the connector Inventory, enters the server's address, and chooses how Claude authenticates to it.

Next she selects **Discover tools**, which asks the server which tools it offers. The attempt fails because the server cannot be reached from her browser. That does not end the setup. On the next step she adds the tool names by hand: one that looks up equipment and one that deletes records.

Two decisions remain before saving.

- Under **Apply to**, she chooses which products receive the connector. She selects Claude Desktop only.
- Under **Tool policy**, she switches off the delete tool, which she does not want, and leaves the lookup tool on.

Dana saves the connector. A colleague asks whether Claude will now run lookups unannounced. It will not, because members are still asked before Claude uses a tool that the policy allows.

The same colleague offers to schedule a push to every laptop. Dana declines, since there is nothing to push. Each copy of Claude Desktop picks up the Inventory connector when it next checks for changes, and a newly added plugin would reach members the same way.